A junior associate wonders which withheld documents are safe enough to pass without a note to the partner. In Anthropic's claude-for-legal litigation-legal plugin, the privilege-log-review skill lists four kinds of entries as confidently privileged (✅, designation kept, no flag):

- communications between client and outside counsel seeking or providing legal advice, with no third parties copied
- communications between client and in-house counsel that are clearly legal, not business, advice, with no third parties
- work product created in anticipation of litigation, by or for counsel
- communications within the control group about legal strategy

The in-house item has a limit. When the jurisdiction is non-US or the matter touches EU regulators, the skill has no ✅ tier for in-house communications, and all of them are flagged for attorney review with a jurisdiction note. The ✅ tier bypasses attorney review, and under *Akzo Nobel* in-house communications are compellable in EU competition proceedings.